The quote-build skill gives its chain position as the final step of Chain 1, RFQ to quote, in the Claude for Manufacturing plugin. It depends on two other skills, `customer-inquiry-intake` and `data-consolidate`. The two feed quote-build as independent inputs; the arrangement is not a pipe in which one passes through the other on its way to the quote.